A backend developer, signed in with a Claude account on Claude Desktop v3.1623.0 or later, can't start a session on her approved machine. She forwards the error details to the admin:

```text
SSH host "bastion.example.com" is not allowed by your organization's managed settings. It is a jump host on the way to "devbox".
```

A jump host, a server on the way to the destination, is missing from `sshHostAllowlist`, the list of approved hosts in Claude Code's managed settings. The `SSH host` in the error is the hostname to add. The admin adds `bastion.example.com` in every managed source that sets a list, then has users quit and reopen Desktop. If more than one jump host is missing, the error names one at a time, so a second error may follow. Listing a host also lets users start sessions on it.